`ToolBash20250124` is the typed form of the Claude API's bash tool in the Java, C# and PHP SDKs, and the Go SDK uses `ToolBash20250124Param`. The declarations look like this.

Go:
```go
anthropic.ToolUnionParam{OfBashTool20250124: &anthropic.ToolBash20250124Param{}}
```

Java, with the class from `com.anthropic.models.messages`:
```java
.addTool(ToolBash20250124.builder().build())
```

C#, with the class from `Anthropic.Models.Messages`:
```csharp
Tools = [new ToolBash20250124()]
```

PHP:
```php
tools: [new \Anthropic\Messages\ToolBash20250124()]
```

Each form declares the Anthropic-defined tool that lets Claude request shell commands for the application to run.